A user profile, in the beta user profiles feature of the Claude API, is a record of an entity that a platform serves through the API. The entity can be an end-user of the platform's product or a company to which the platform resells Claude access. Each profile has an `id` prefixed `uprof_`. Sending that `id` in the `anthropic-user-profile-id` header attributes a request to the entity, and three kinds of request can carry the header: Messages, Message Batches and token counting.

```
anthropic-user-profile-id: uprof_...
```